# Design note: where users see confirmation prompts in a directory connector

Two things an author declares for an MCP connector in Anthropic's directory influence when a Claude user is asked to confirm an action: tool annotations and allowed link URIs.

## Tool calls

Annotations are metadata attached to a tool. The directory requires a `title` on every tool, together with whichever hint fits. A read-only tool gets `readOnlyHint: true`, and a tool that modifies or deletes data gets `destructiveHint: true`.

Claude can draw on these hints when deciding whether to ask first. A read-only tool can run with no per-call confirmation, while a destructive tool can require one. Neither result is guaranteed by the hint alone, because the user's settings, the organization's settings and the conversation's permission setting can each affect it. A design should therefore avoid assuming that a prompt always appears or never appears.

Reads and writes also have to sit in separate tools. A catch-all tool must become one read-only tool plus one or more write tools, preferably with create, update and delete apart from each other. Explaining in a single description which operations are safe doesn't count as separation.

## Links

For a server that calls `ui/open-link`, declaring allowed link URIs in the submission is recommended.

| Link | Result |
|---|---|
| Declared HTTPS origin | Opens with no confirmation prompt |
| Declared custom URI scheme, outside Claude Desktop | Opens with no confirmation prompt |
| Any other web link | The user is still prompted |

The prompt-free treatment of custom URI schemes holds outside Claude Desktop, so a flow meant for Claude Desktop users shouldn't rely on it.